**Last quarter's adoption figure shrank**

A training coordinator reports monthly on how many employees use Claude. Rechecking an old month, she finds a lower number than the one in her slides.

Her figure comes from active user counts in Claude for Government, and release 2026.11.03.1 changed their definition on the Analytics page and in the Organization Analytics connector. A member was from then on counted only when Claude answered at least one of their requests in the period. Opening Claude Desktop without sending a message no longer counts.

Past periods are counted the same way, so an old month can drop if it included people who only opened the app. For a consistent trend, she should pull all months again from the Analytics page or the connector instead of mixing them with numbers she saved before that release.